The beta `compact-2026-09-04` adds on-demand compaction to Claude Platform. A request asks for it with this field:

```json
"compaction": {"type": "summarize"}
```

It is the append-only form of two harness patterns: compacting in the background and compacting while keeping the recent tail of a conversation. Thinking in the kept turns stays valid. This form is offered on the Claude API, Claude Platform on AWS, Google Cloud Vertex AI, Microsoft Foundry and Claude in Amazon Bedrock (`bedrock-mantle`). Supported models differ by platform, so a model not listed for a platform should be treated as unsupported there.